Your own team's work and your customers' Claude traffic take different routes. For the team, you get the safeguards for your internal organization. For customers, you need Anthropic's approval, and the people to ask are your Anthropic account team or, when you have none, the Anthropic sales team. A company that lacks approval for its own use has to apply for that before anything else. These are the entry steps for Enterprise Frontier Safeguards (EFS), whose customer offering is in beta.